**Replacing `id` when reading a delete response in the Anthropic PHP SDK**

Reading the generic `id` from a delete response became deprecated in stages across December 2026 in the Anthropic PHP SDK. The first stage came on 2026-12-14 with version 1.21.0. Claude Tag delete responses followed on 2026-12-18 in version 1.23.0, and a further set followed on 2026-12-21 in version 1.24.0. Each time, the replacement was a field named for the deleted resource, for example `message_batch_id` for a message batch or `skill_id` for a skill.